Late at night, a script at a logistics firm has to talk to the company's Zoom account with nobody present to sign in. Kwame, the IT administrator writing it, has the client ID and secret and wonders whether one more setting is missing.

The OAuth environment variables reference of the Zoom plugin, which is partner-built and lives in Anthropic's knowledge-work-plugins repository, lists `ZOOM_ACCOUNT_ID` as required for Server-to-Server (S2S) OAuth. It is used for the account-level token grant. Kwame finds the value in Zoom Marketplace, in the Server-to-Server OAuth app credentials, and adds it beside the two keys the reference marks as required:

```
ZOOM_CLIENT_ID=
ZOOM_CLIENT_SECRET=
ZOOM_ACCOUNT_ID=
```

The fourth standard key, `ZOOM_REDIRECT_URI`, is listed as required for user-level OAuth instead.